Zero input tokens is what a spent one-turn system message costs in the Claude Messages API. From the request in which a later `role: "user"` message first exists, and on each subsequent request, it renders nothing to the model while still being sent in `messages`. This happens to system messages carrying `clear_at: "next_user_message"`, a beta feature that requires the `mid-conversation-system-clear-at-2026-08-21` header. The term for a message in that state is cleared.